**I need a check to run before every single commit. Is a bold "ALWAYS do this" line in CLAUDE.md enough?**

No. Claude Code treats CLAUDE.md as context: Claude tries to follow it, but compliance isn't guaranteed. For anything that has to happen at a specific point, whether before every commit or after each file edit, write a hook instead. Hooks are shell commands that Claude Code executes at fixed lifecycle events, and they apply regardless of what Claude decides to do. Keep CLAUDE.md for facts Claude should hold in every session, such as build commands, conventions and project layout.